An alert fires in a wind-farm inspection report tool whenever a message arrives without text. It began firing once the team let its Claude Managed Agents (beta) agent, running `claude-sonnet-5-6`, consult `claude-opus-5-6` as an advisor, a model asked for guidance mid-turn. The logged content was:

```json
[{"type": "redacted"}]
```

Nothing went missing. Whether a client can read advice is the advisor model's policy, and Claude Opus 5.6 is a redacted advisor. The agent reads the complete advice server-side, while the client sees this placeholder in the `agent.thread_message_received` event. Looking elsewhere does not reveal the text, because the redaction applies on every client surface. The alert should treat a redacted block from `anthropic.advisor` as a normal delivery. Agents on Claude Sonnet 5.5 and later can pair only with redacted advisors, so readable advice is unavailable for this agent.